`harness-write` is the stage 3 skill of Harness Loop by Thinh Le, a Claude marketplace plugin for AI coding agents. It is used when implementing slices from a technical design that has already been settled. The skill builds against the recorded contracts, has one builder per area working in parallel, and records the as-built contract.